# A validation error from `status` or `wait_20261101` in a batch

A batched Claude request fails validation if one of its `tool_result` blocks carries `status`, and the same happens if it includes the `wait_20261101` tool. Tool use in general is allowed in the Message Batches API, including all server tools. These two elements are rejected because they belong to Async tools, which batch requests cannot use.